# Size limits under skill scanning

When skill scanning is on in Claude Desktop on third-party (3P), a Claude model on the organization's inference provider reads the text of user-saved skills and uploaded plugins. How much text the app accepts depends on the organization's model list.

**Models that allow larger skills.** For a larger skill, Claude Desktop's order of preference is Claude Opus 5.6, Claude Opus 5.5, Claude Sonnet 5.6, then Claude Sonnet 5.5. Versions before 19.56994.0 count only Claude Opus 5.5 and Claude Sonnet 5.5.

**Skills.** If the list has one of these models under a recognized ID, a skill can hold up to 1 MB of text. With any other list, the app won't save a skill that has a text file over 100 KB or more than 400 KB of text. Before version 18.35363.0, 100 KB and 400 KB apply to every model list.

**Plugins.** In 20.10192.0 or later, the app refuses an uploaded plugin with more than 3.2 MB of text. Before 20.12914.0, that ceiling is 1 MB, or 400 KB without a model that allows larger skills. A single text file of about 1 MB or more is also refused, and the threshold falls to about 400 KB without such a model.

**The context window.** One megabyte of text can exceed 200K tokens, so the scan depends on the model's 1M-token context window. A provider or gateway that rejects requests of that length makes the scan fail: the item shows **Not reviewed**, which leaves the saved version unusable, and **Retry** fails the same way. Before 20.10192.0, a user who edited a skill then can't return to its earlier version.